**Go dev here, using the Claude SDK tool runner for a long agent job. Which call shrinks the history mid-run, and does it cut off a tool that's still working?**

Call `CompactBeforeNextTurn()` on the runner. It triggers on-demand compaction, a beta Claude API feature that replaces a conversation with a signed summary. Nothing gets cut off: the runner lets the current turn and its tool calls complete, sends the compaction request, and then swaps its history for the message that comes back.

C# uses the same name as Go. Python's is `compact_before_next_turn()`, Ruby's is `compact_before_next_turn`, and TypeScript, Java and PHP use `compactBeforeNextTurn()`.

One setup step is yours. Create the runner with the `compact-2026-09-04` beta, since the runner won't add that beta for you.